Catching OWASP vulnerabilities, auth issues and data exposure is the aim of one subagent (a specialized Claude instance with its own tools) suggested by Anthropic's claude-code-setup plugin. For safety it holds only the read-only tools Read, Grep and Glob, and its model is sonnet. Four kinds of evidence trigger the suggestion: `auth/`, `login` or `session` patterns indicating auth code; `stripe`, `payment` or `billing` indicating payment processing; `user`, `profile` or `pii` indicating user data handling; and environment variable patterns indicating API keys in code. In the plugin's claude-automation-recommender skill, the template is named security-reviewer.